# Troubleshooting: `inference_data_privacy` in the Create Workspace Response

The `BetaWorkspace` object returned by the Claude API's `POST /v1/organizations/workspaces` can include `inference_data_privacy`, which reports where the Workspace's retained inference data and transcript copies go and whether Anthropic's human review applies.

**Symptom: the whole object is missing.**
The API returns it only when the request sends `efs-2026-10-01` in the `anthropic-beta` header. A request that includes it (credentials omitted):

```http
POST /v1/organizations/workspaces
anthropic-beta: efs-2026-10-01

{"name": "Support tools"}
```

**Symptom: the object contains `safeguards_storage` and nothing else.**
This is a normal shape. `safeguards_storage` is included even for organizations that don't have External Storage enabled. The other two fields, `human_review` and `transcripts_storage`, each appear only if the corresponding feature is enabled.

**Symptom: `human_review` shows `"type": "disabled"`, and you want to know whether review is off.**
The setting alone does not settle it. Its `type` is `"disabled"` or `"enabled"`, and human review is off only while two conditions hold together: the setting is `disabled`, and Anthropic's approval stands.

**Symptom: no transcript copies are being made.**
Look at `transcripts_storage`, which governs copies of the Workspace's transcripts and its cases, meaning Anthropic's safety findings about those transcripts. A `type` of `internal` means no External Storage is used for this purpose, so no copies are made at all. Copies are sent out when the type is `external`, to the External Storage that `external_storage_id` names. If the value was changed recently, the change may not have taken effect yet.